Smart vending machines at train stations describe snacks using the Claude API, and their Go controller has two warning lights: one for "service refused the request" and one for "no network". Right now any failure turns on both.

The error's type separates the cases. If the API replies with a non-success status code, the Anthropic Go SDK returns `*anthropic.Error`. If the SDK cannot connect, the error chain holds a `*url.Error`, possibly wrapping a `*net.OpError`. Go's `errors.As` finds either one:

```go
var apierr *anthropic.Error
var urlErr *url.Error
switch {
case errors.As(err, &apierr):
	fmt.Println("API error, status", apierr.StatusCode)
case errors.As(err, &urlErr):
	fmt.Println("could not connect:", urlErr)
default:
	fmt.Println("other failure:", err)
}
```

The default branch stays because errors that do not come from the API can have other types.